**Q: I run a small online shop and I'm new to all this. Can I tell when a Claude agent is browsing my site for somebody, and do I get a say in it?**

Yes to both. When a Claude product such as Claude Duet uses an Anthropic-hosted browser to carry out a user's task (agentic browser use), you have two signals. The first is the token `Claude-Agent` in the request's User-Agent header. The second is the source IP address, which Anthropic publishes at https://claude.com/.well-known/sail, listed under Claude-Agent. Use them together, because anyone can copy a User-Agent header, and the IP check tells you whether the traffic is genuine. Once you can identify it, you choose whether to allow or disallow it on your shop.